DXC Technology used Claude to shorten claims document intake for the carriers that run claims through its platforms. Anthropic's case study on DXC reports that backlogs which ran for days now take minutes or less, and that documents are classified in under a second. The case study adds that faster settlement means lower claim severity, and that adjusters can focus their judgment where it matters rather than across everything.